**The test customer and the path to launch**

A test customer is a second Claude organization of your own, used to try Linked billing (Claude Platform OAuth, beta) end to end. It pays real money for the requests you bill to it. With it, you confirm in the Claude Console that the link exists and that the charge went to the right organization. Once that works, publish the OAuth app so customers can link it. Your product should also tell them what they pay for: only the Claude usage that they and their users cause in it.